**Q: Apart from lowering effort, is there a prompt-level trick for getting a Claude agent to wrap up sooner? Our jobs have to finish before a morning deadline.**

There is one for cases where wall-clock time matters: tell Claude that time matters, and show it how much time has elapsed. In Anthropic's published runs, tasks handled this way finished sooner and cost less per task.

The gain came with a small cost in score, so this is a tradeoff rather than a free win. Run it against your eval on your own model and workload, and keep it only if quality stays acceptable. On the Claude API, append the elapsed time as a new message after the newest user message, and never rewrite `system` to carry it.